While a spreadsheet-cleanup agent is still running tools across a membership list, the club secretary types, "Dates should be day first." The developer wants that detail absorbed into the cleanup, not taken as a new job that replaces it.

On Claude Opus 5.6, relay the text through the Messages API as a mid-conversation system message, placed after the next tool result:

```json
{"role": "system", "content": "The user added while tools were running: dates should be day first."}
```

Delivered there, it lets Claude Opus 5.6 fold the follow-up into the work under way instead of switching to it as a fresh request.

Two models need different handling. With Claude Sonnet 5.5 and Claude Haiku 5.5, skip the system message and append the secretary's words as a `text` block after the last `tool_result` block, inside the same `user` message that returns the tool results.